**Q: Any concrete customer cases where specialist subagents caused problems?**

Anthropic gives two examples, without naming the companies, in its October 22, 2026 article "Building agents: When to fold subagents into your main agent loop." One company had a dozen specialist subagents inside its customer-facing agent. It found that they made a consistent on-brand experience difficult to maintain, and that they added latency that hurt the user experience. In the second example, a customer evaluated its multi-agent harness against a single agent loop and saw a roughly 2x faster runtime with the single loop. Anthropic cites that result to support its point that multi-agent architectural complexity adds latency.